Each slide of a banking company profile passes through user approval before the following one exists. Claude produces a single slide using PptxGenJS, presents its image alongside a download link, and waits for the user to confirm explicitly. The instruction reads "STOP and wait for explicit user approval", and it appears in fsi-strip-profile, the strip profile skill that Anthropic keeps in the investment-banking plugin of anthropics/financial-services.